A themed findings doc made from a folder of customer interview transcripts, a competitive landscape drawn from a dozen vendor sites, and a weekly revenue brief scheduled for Friday morning have something in common: each is a deliverable, not an answer. The revenue task pulls metrics from connected tools and leaves a formatted brief in a shared folder. For research, analysis and finished documents, decks or spreadsheets like these, Anthropic's deployment guide recommends Claude Cowork, citing its folder access, enterprise connectors, browser, skills, scheduled tasks and plugins.